A developer on Claude Platform who wants to create user profiles for end customers and attach the profile IDs to requests can do both without any zero data retention (ZDR) agreement. The agreement matters when the company offers ZDR to those end customers in a promptable offering, which also requires checking who is eligible. Its name in Anthropic's Verification Portal is the Platform Zero Data Retention terms.